**`traces: {content_mode: :content}` explained (Anthropic Ruby SDK)**

`traces: {content_mode: :content}` sets the OpenTelemetry content mode for an Anthropic Ruby SDK client. The outer key, `traces:`, is an entry in the `open_telemetry:` hash passed to `Anthropic::Client.new`. The inner key, `content_mode:`, takes a Ruby symbol, which is `:content` in this example. In the same hash, `tracer_provider:` is a sibling of `traces:`, so `content_mode:` sits one level deeper than the tracer provider does.

```ruby
client = Anthropic::Client.new(open_telemetry: {tracer_provider: OpenTelemetry.tracer_provider, traces: {content_mode: :content}})
```